To start a Claude Managed Agents (beta) session on one specific version of an agent, rather than on whichever version is newest, pass the object `{type: "agent", id, version}`. To have each new session pick up the latest version automatically, pass only the ID as a string, for example `"agent_abc123"`. Both values go in the same place, the `agent` field of the `POST /v1/sessions` request.